**Q: How do I avoid connecting twice to the same Zoom RTMS stream, and clean up afterwards?**

The complete `@zoom/rtms` example in the partner-built Zoom plugin's SDK Quickstart tracks clients in a `Map` keyed by `payload.rtms_stream_id`. A start event for a stream that already has a client is skipped. A stop event calls `client.leave()` and deletes the entry, and `onLeave` deletes it too.

```javascript
const RTMS_EVENTS = ["meeting.rtms_started", "webinar.rtms_started", "session.rtms_started"];
const RTMS_STOP_EVENTS = ["meeting.rtms_stopped", "webinar.rtms_stopped", "session.rtms_stopped"];
const clients = new Map();

rtms.onWebhookEvent(({ event, payload }) => {
  const streamId = payload?.rtms_stream_id;

  if (RTMS_STOP_EVENTS.includes(event)) {
    const client = clients.get(streamId);
    if (client) {
      client.leave();
      clients.delete(streamId);
    }
    return;
  }

  if (!RTMS_EVENTS.includes(event)) return;
  if (clients.has(streamId)) return;

  const client = new rtms.Client();
  clients.set(streamId, client);

  client.onLeave((reason) => {
    clients.delete(streamId);
  });

  client.join(payload);
});
```